**Checking whether an application repeats its content**

The deciding question for a developer using Claude on Amazon Bedrock is whether the same text goes out in more than one request. If every request is entirely new, no saved work exists that could be reused. If the text does repeat, Claude can reuse the computation from an earlier request, and such repetition happens extremely often in real applications. Repeated content is the condition under which prompt caching is worth using.